A Claude Code plugin is a directory that holds components such as skills, agents, hooks, and MCP servers. Claude Code installs that directory and loads it as one unit, so the pieces inside arrive together instead of being set up one at a time. Those four component types are common examples, not a complete list: a plugin can hold other components as well.